Monday mornings are a scramble for Priya, an account executive selling warehouse equipment. She has thirty open deals and picks which ones to chase by scrolling through the list and trusting her gut. Twice she has noticed a stalled deal only after it went cold.

What she wants is a ranked view with warnings and a to-do list, and that is what the `/pipeline-review` skill does. It comes with the Sales plugin for Claude Cowork and analyzes pipeline health in three ways: it prioritizes deals, flags risks, and produces a weekly action plan.

Priya adds the Sales plugin and opens `/pipeline-review` in Cowork. The skill is a starting point that she can edit with her feedback. If her company's admin manages plugins, she may find that the Sales plugin isn't available to her yet.